Asking about one's deals, calls and pipeline from inside Claude, and getting responses that rest on one's own data in Nooks, is the use that the Claude marketplace listing gives for the Nooks plugin. A seller with a question about a deal or a call can raise it in Claude, and the listing says the reply is grounded in that seller's Nooks data. The same page presents Nooks as a platform where human sellers work together with AI agents.